Step-by-step guidance for Claude, concrete usage examples, and a short block of metadata all go into a single file when you write an Agent Skill. The metadata comes first as YAML frontmatter and must hold `name` and `description`. A title, an instructions heading and an examples heading follow in Markdown:

```markdown
---
name: pdf-processing
description: Extract text and tables from PDF files, fill forms, merge documents. Use when working with PDF files or when the user mentions PDFs, forms, or document extraction.
---

# PDF Processing

## Instructions
[step-by-step guidance]

## Examples
[concrete uses]
```

This file is `SKILL.md`, which every Skill requires.